A recipe-parsing service streams JSON that follows a schema. Its parser crashes now and then on a half-written object followed by a second one. The service combines structured outputs with server-side fallback, the Claude API beta that retries refusals on another model.

After a refusal partway through a stream, unfinished JSON can precede the `fallback` block. Parse the last `text` block instead of joining them all.

The format normally carries over, but an entry in `fallbacks` can clear it. Under `server-side-fallback-2026-07-01`, a `null` `output_config` or `format` on the entry does that. Under `server-side-fallback-2026-06-01`, an entry's `output_config` without `format` does. Check entries for these if a backup stops following the schema. A request with a schema might also get no fallback at all, so the service must handle refusals.